**Q: Our company runs on a cloud provider and we want to use Claude through it. Are there Claude Academy courses for that, say for AWS or Google?**

Claude Academy has two courses of this kind on its Claude Platform page. "Claude with Amazon Bedrock" contains 65 lessons and 8 quizzes. "Claude on Google Cloud" contains 66 lessons and 9 quizzes. Pick the one that matches where you work: the Amazon Bedrock course if your team uses Bedrock, or the Google Cloud course if your team uses Google Cloud. Both are long, close in lesson count to the 67-lesson Building with the Claude API course.